A developer at a brewery chain is replacing the certificate authority (CA) that setup created for a Claude Enterprise MCP tunnel. He plans to delete the old CA before lunch and finish in the afternoon.

He should not leave that gap. Deleting the stored CA is irreversible, and until setup passes again, nothing can renew the proxy's server certificate. Setup has to run immediately afterward. The tunnel must also already have room for a new CA.

On Helm, the deletion clears four keys in the `mcp-tunnel` Secret (use your install's name if it differs):

```bash
kubectl -n mcp-tunnel patch secret mcp-tunnel \
  -p '{"data":{"ca.crt":null,"ca.key":null,"ca-pending.crt":null,"ca-pending.key":null}}'
```

On Docker Compose, it removes two files, run from the deployment directory on the first host:

```bash
sudo rm data/ca.crt data/ca.key
```

He waits until he has the setup token ready and time to do both steps together.